**Q: I learn best hands-on, but the GitHub tutorial for prompting Claude looks like more than I want right now. Is there a lighter option?**

Try the Google Sheets prompting tutorial. It is a lighter-weight version of Anthropic's prompt engineering tutorial, delivered as an interactive spreadsheet:

https://docs.google.com/spreadsheets/d/19jzLgRruG9kjUQNKtCg1ZjdD6l6weA6qRXG5zLIAhC8

It is one of two interactive tutorials that hands-on learners can start with. The other is the example-filled one you already found on GitHub, `anthropics/prompt-eng-interactive-tutorial`, which was written for Claude 3 models. For the living reference on Claude prompting techniques, including tuning guidance for Claude's latest models, read the Claude docs page "Prompting best practices".